A Ruby gem that moderates comments for a knitting forum refers to SDK constants for a message's body and for its speaker. Its author is preparing a release for Ruby SDK v2 (API version `2026-10-21`) and needs to know which references survive.

The speaker references do: the `Role` enum modules stay. The body references do not, because `MessageParam::Content` and `BetaMessageParam::Content` are removed. The replacement depends on the kind of message.

For `MessageParam::Content`, the gem should use `Anthropic::MessageContentParam`, or `Anthropic::SystemMessageParam::Content` where the message is a system message. For the beta constant `BetaMessageParam::Content`, it should use `Anthropic::Beta::BetaMessageContentParam`, or `Anthropic::Beta::BetaSystemMessageParam::Content` for a system message. Names that begin with `Beta` live under `Anthropic::Beta`, and the rest live under `Anthropic`.